**Can I just repoint my rules before archiving the old issuer?**

*We're moving to a new identity provider in our Claude API organization. My plan: edit each federation rule to use the new provider, then archive the old one. Any problem?*

The editing step won't work, because a federation rule's issuer cannot be changed. The old federation issuer (the registered external OIDC identity provider) also can't be archived while live, non-archived rules reference it: the Archive Federation Issuer endpoint answers with HTTP 400.

You have two options for those rules. Archive them first, or recreate them against another issuer, which suits a migration like yours. When no live rule references the old issuer any longer, call `POST /v1/organizations/federation_issuers/{federation_issuer_id}/archive` with an OAuth access token that has the `org:admin` scope.